**Upgrade first, or add reasoning first?**

A ferry company's crew rostering service has called `claude-sonnet-4-6` on the Claude API for some time, and a smaller notification job uses `claude-haiku-4-5-20251001`. Rosters with overlapping shifts keep coming out wrong. The developer wants the model to work through conflicts before answering and assumes that this means moving to the 5.x generation.

The move isn't a precondition. Thinking, the stable feature in which Claude works on a problem before it answers, supports six Claude 4.x models:

- `claude-opus-4-8`
- `claude-opus-4-7`
- `claude-opus-4-6`
- `claude-sonnet-4-6`
- `claude-opus-4-5-20251101`
- `claude-haiku-4-5-20251001`

Both of the company's models are on that list. The roster service is the better place to begin, since thinking helps most when an answer depends on steps. The short notifications are likely to gain little.